Three afternoons went into one 400 error on a vineyard's harvest logging app. The app runs on Claude Sonnet 5.6 and demands a call to `log_harvest` on every request, and the developer kept switching thinking on, off and between modes.

Thinking was never the cause. Demanding a call with `tool_choice` type `any` or `tool` is forced tool use, and the Claude API rejects it, whatever the thinking setting, on Claude Sonnet 5.6, Sonnet 5.5, Opus 5.6, Opus 5.5, Fable 5.2, Fable 5.1, Mythos 5.2 and Mythos 5.1.

To stay on Claude Sonnet 5.6, leave `tool_choice` at `auto`, which works on every model, and ask for the tool in the `user` message: "Use the log_harvest tool in your response." Claude might still answer without calling it, so check for a `tool_use` block. All other models, Claude Opus 5 among them, accept forced tool use.